**When progress updates start and stop in MCP**

Once an operation has completed, a Model Context Protocol (MCP) server MUST NOT keep reporting on it, since version 2026-07-28 requires progress notifications to stop at that point. Completion is when the server returns the method response. Any updates arrive earlier, during the run, and they follow the client's method request carrying a `progressToken`. This order of request, notifications and response is the MCP progress flow.